A laptop used for building and testing Claude calls against Google's managed service needs one tool installed: the gcloud CLI. The tool alone is not enough, because the calls also depend on a Google Cloud project that is able to use Agent Platform. Both items are setup requirements of Claude Models on Google Cloud (Google managed), with the gcloud CLI needed specifically for local development.